# How to Check the Inputs to a Stockout Date with inventory-planner

In the inventory-planner skill of Anthropic's small-business plugin, everything downstream is stock divided by velocity, where velocity is units sold per day. These four checks, drawn from the skill's gotchas reference, test both numbers before an order is sized.

1. **Date the stock count.** Ask when the count was taken instead of projecting from today at face value. A two-week-old count on a fast mover yields a stockout date already in the past. Either net out the sales since the count or request a fresh count on the fast movers, and state which was done.

2. **Split the product by variant.** In the skill's example, "Filter, 20x25: 4.1/day, 38 on hand, healthy" hides two problems: the 1-inch size runs out in four days, while the 4-inch has nine months of cover. A product-level number shows neither the size that stocks out nor the size that accumulates.

3. **Divide by in-stock days only.** Days with an empty shelf are suppressed demand, not slow sales. An item that sold 12 units during 8 in-stock days is planned at 1.5 per day, not the 0.43 per day that a 28-day average gives.

4. **Compare the 7-day and 28-day rates.** One bulk order makes an ordinary item look like a runaway for seven days, and 60 days of cover sized on that rate leaves a pallet the owner will look at for a year. For rates of 5.8 and 0.4 per day, the skill's good example reads:

```
7-day rate is 14x the 28-day rate. Looking at the orders: one sale of 40 units
on the 9th. That is a job, not a trend. Sizing on the 28-day rate and noting
it in case that customer comes back.
```